Context editing is a Claude API feature that clears content from the context. Clearing is based on thresholds, and there is also a minimum-to-clear setting. Context editing has an effect on the prompt cache, so a developer who uses prompt caching should account for that when configuring the thresholds and the minimum-to-clear setting.